An administrator who wants organization-wide activity figures for a span of dates, such as how many users were active each day last month, can fetch them from the Claude API. Access is offered to organizations on a Claude Enterprise plan, and the API key used needs the `read:analytics` scope. The beta endpoint that serves this need is Get Activity Summaries, at `GET /v1/organizations/analytics/summaries`.